An endpoint administrator at a retailer is drafting two long checklists for the Claude Code rollout: one for centrally managed laptops and one for developers who configure their own. All traffic will pass through an LLM gateway, the company's relay to the model provider.

One short list covers both groups. Every developer machine needs the gateway address and a credential. He can distribute them centrally through managed settings or give developers the values to set themselves, and the same set of variables applies on either path.

Most rollouts need only a credential and `ANTHROPIC_BASE_URL`, which sends Claude Code's model requests to the gateway. That variable belongs in every rollout unless a provider-specific base URL such as `ANTHROPIC_BEDROCK_BASE_URL` is used. The remaining gateway variables are conditional, and he adds them only when his gateway setup calls for them.